Claude ran Mercado Libre's wide-scale autonomous changes, according to Anthropic's case study on the Latin American e-commerce and financial technology company. Over the year before the case study, agents working with human oversight reviewed more than 500,000 code submissions. In the same period, those agents migrated roughly 9,000 services to newer platforms.